**Q: I'm mostly interested in my CGM data. Does the Levels connector have one generic glucose tool, or several?**

Several. The Levels connector, which brings data from Levels into Claude, lists three tools with glucose in the name: `get_glucose_readings`, `get_glucose_spikes` and `get_glucose_summary`. Three more cover related data: `get_day_stats`, `get_trends` and `get_zones`. Levels connects a continuous glucose monitor (CGM) with food logs and lab results, and these tool names line up with what its Claude marketplace listing says a user can see: daily stats, glucose readings and spikes, Zones, and long-range trends of up to 12 months. A user can ask about this data in plain language.